The same mistake has turned up in review twice this sprint, and a tech lead at a media company also hears complaints that minor remarks bury the useful ones. Anthropic's AI-native SDLC playbook has a step for each problem. When a PR review flags a mistake for the second time, the correction goes into CLAUDE.md, the repository's instruction file for Claude, as part of that review. Because review reads CLAUDE.md, the mistake is caught from the next PR onwards. Review also flags when a change has made CLAUDE.md outdated. For the noise, the tech lead tunes the setup once a month by rating findings so the reviewer improves and by capping Nit (minor finding) volume in REVIEW.md, the review policy file. Generated paths and anything CI already enforces are excluded.